# Exercise: audit a spreadsheet-filling agent for Claude Haiku 5.5

An agent operates a desktop spreadsheet through computer use on the Messages API. Its author changed `model` from `claude-haiku-4-5` to `claude-haiku-5-5` and touched nothing else. Each request still contains:

- (a) the `computer_20250124` tool and the `computer-use-2025-01-24` beta header
- (b) the `fine-grained-tool-streaming-2025-05-14` beta header, for a user-defined tool called `save_row`
- (c) a `temperature` value and a `top_k` value
- (d) `thinking: {"type": "disabled"}`, plus a last message with the assistant role whose content is `{`, intended to force JSON

Decide what has to change before reading on.

## Answers

**(a)** That tool and header are how Claude Haiku 4.5 does computer use, and Claude Haiku 5.5 returns a 400 error when a request declares the tool. Delete the header and put this entry in `tools`:

```json
{"type": "computer_toolset_20260801"}
```

The swap is not the whole job. The request and agent-loop changes described for migrating from `computer_20251124` apply as well.

**(b)** Once the fix for (a) is in, this header causes a new failure: sent together with a toolset entry, it returns a 400 error. Remove it and set `eager_input_streaming: true` on `save_row` and on any other user-defined tool that needs fine-grained streaming.

**(c)** Both values go. Requests to Claude Haiku 5.5 omit `temperature`, `top_p` and `top_k`, and the prompt guides behavior in their place.

**(d)** The trailing assistant turn is a prefill, meaning text that the model is expected to continue. It worked on Claude Haiku 4.5 because thinking was off, but disabling thinking does not rescue it on Claude Haiku 5.5, which rejects it with a 400 error. End `messages` with a user turn and get the JSON through structured outputs. Had the prefill been choosing a category label, a tool with enum fields would be the replacement.